One hour seemed a comfortable validity period to a developer whose video-subtitling agent calls slow rendering tools, so he looked for a way to extend its signed tokens. A self-hosted Claude Managed Agents server caps that period well below an hour.

`agent_identity.token_lifetime` (env `CMA_AGENT_IDENTITY__TOKEN_LIFETIME`) sets the time from an agent token's `iat` claim (when it was issued) to its `exp` claim (when it expires). The default is `5m` and the maximum is `15m`. The minimum is tied to another setting: it equals `limits.mcp_call_timeout` plus `1m`. With a call timeout of `6m`, for example, the lifetime must fall between `7m` and `15m`, so the developer could choose `10m`.

Shortening the value later doesn't cut off tokens already in use. A token that has been sent stays valid until its own `exp`.